To launch test runs of a language-flashcard generator, a developer has been scanning command output by eye for the ID that tells a session where to run, then pasting it by hand. She uses the Docker Compose development stack for self-hosted Claude Managed Agents.

The value can be looked up by name, because the Compose stack calls its environment `compose-sandbox`. With the `ant` CLI pointed at her server through `ANTHROPIC_BASE_URL` and `ANTHROPIC_API_KEY`, she stores the ID in a shell variable:

```bash
ENVIRONMENT_ID=$(ant beta:environments list --format raw \
  --transform 'data.#(name=="compose-sandbox").id' --raw-output)
```

The `--transform` expression selects the entry named `compose-sandbox` and returns its `id`. She then passes `"$ENVIRONMENT_ID"` as `--environment-id` to `ant beta:sessions create` when starting a session.